# Questions and Answers on the Common Room Watchlist Skill

**What is the skill, and where is it kept?**
It is one of the skills in the partner-built Common Room plugin, in the anthropics/knowledge-work-plugins repository. It checks a seller's accounts and champions for changes since the last check, ranks what calls for action, and hands off the follow-up.

**Which changes does it cover?**
The list runs from intent and web visits, score jumps and new people engaging to hiring and news, opportunity changes, buyers who left and champions who joined a new company.

**Why does a report show a score without its earlier value?**
According to the skill, scores and CRM fields are returned as current values with no history, and Claude is instructed never to present one as old → new. A jump in score or intent, or a change in an opportunity's stage or amount, is called a change only when a dated activity or signal in the window shows it. Otherwise the present value appears as context.

**Who counts as a champion?**
The skill proposes a set from the workspace's own data. It can draw on contacts tagged "Champion" or something similar (found with commonroom_list_objects, objectType Tag), a Champion or Economic Buyer Spark persona, power users by product usage, or a segment the seller names. Contacts on closed-won opportunities are another option if Salesforce opportunities are mapped.

**Why might a segment query return nothing?**
Segments in `Me.segments` hold either contacts or organizations, and `memberSegmentId` matches only the contact kind, such as a champion list. Account queries take `groupSegmentId`. To reach contacts at those accounts, the Contact filter nests an Organization group, with `target` "Organization", that carries `groupSegmentId`. When one comes back empty, the skill has Claude check the segment's `entityCount` before it reports no changes.